A chemistry graduate student pays for a Pro plan and wants to try the Claude model meant for the most ambitious scientific work. Before starting, he checks whether his subscription's regular allowance covers it.

The model is Claude Fable 5.2, and Anthropic says it is available on all paid Claude plans. How it draws on usage depends on the plan, however. Anthropic's November 12, 2026 article states that Pro plans, and standard seats on Team and seat-based Enterprise plans, don't include Fable 5.2 in their limits outside limited-time launch offers. On those plans and seats, Fable 5.2 runs on usage credits.

For the student, this means he can select Fable 5.2, but unless a launch offer applies, the work will draw on usage credits rather than his Pro limits.